**Someone tried uploading a 45 MB PDF and it was refused. Can I raise the Inference hooks size cap to 50?**

You can't. **Largest file size (MB)** takes whole numbers from 1 to 30, defaults to 30 and can't go higher; 1 MB means 1,048,576 bytes. For file checks (beta, Claude Enterprise), **Files over the limit** decides what happens to a covered file above the limit:

- **Block (default)** refuses the file, except in shadow mode or outside the rollout percentage.
- **Allow with no check** passes the file with no file frame, so your AI security server gets no file verdict request for it.

The second option opens a bypass: a member can skip the check by making a file larger than the limit.